`JSONRPCErrorResponse` is the Model Context Protocol (MCP) 2026-07-28 response type that indicates an error occurred while handling a request. It requires `jsonrpc: "2.0"` and an `error` field of type `Error`. Its `id`, a `RequestId`, is optional. This differs from `JSONRPCResultResponse`, the successful response type, in which `id` is required.

```typescript
interface JSONRPCErrorResponse {
  jsonrpc: "2.0";
  id?: RequestId;
  error: Error;
}
```